**Questions from plugin authors about Claude Code commands**

*Where is the guidance on writing slash commands?*
Anthropic's claude-plugins-official GitHub repository contains the plugin-dev plugin, and version 0.2.0 of its command-development skill covers the topic. The skill is meant for requests to create, add or organize commands, which are reusable Markdown prompts. It also serves questions on command structure, YAML frontmatter fields, dynamic arguments, file references, bash execution and interactive commands using AskUserQuestion.

*Why package a prompt as a command?*
The skill credits commands with four benefits. A prompt is defined once and reused, common workflows become standardized, commands can be distributed across a team or projects, and complex prompts become quick to reach.

*Where do a plugin's commands go?*
They are stored in `plugin-name/commands/`. Users have them when the plugin is installed, and `/help` labels them "(plugin-name)". They exist to provide functionality specific to the plugin.

*Which tools can a command use?*
By default the command inherits its tool access from the conversation. When it requires specific access, the `allowed-tools` field in the frontmatter, the YAML block at the top of the file, names the tools as a string or an array:

```yaml
---
allowed-tools: Read, Write, Edit, Bash(git:*)
---
```

*What do those values mean?*
`Read, Write, Edit` names specific tools, and `Bash(git:*)` limits Bash to git commands. The value `*` stands for all tools, which the skill describes as "rarely needed".